**Q: We want one team exempt from an organization-wide `permissions.deny` rule in Claude Code. Can I give their group a policy in the Enterprise Admin Console with a shorter deny list?**

That won't remove the rule. When the organization and a group's policy both set a list such as `permissions.deny` in the Claude Code JSON, the lists add together. The group gets the organization-wide deny rules plus its own, so a policy can't take an organization-wide deny rule away.

Other settings in the JSON resolve differently. A single value comes from the highest-ranked policy that sets it. The `allowedMcpServers` list works like a single value: the whole list comes from the highest-ranked policy that sets it, and its entries aren't added to another list.